Before moving a theater-ticketing agent to Claude Fable 5.1, an engineer replays captured chats through the company's forwarding service to measure lost reasoning. The run ends with exit code 1 and no usable verdict.

```text
python3 shared/preserved-thinking-migration/drop_block_probe.py captures/ --yes --json probe.json
```

This probe, part of the `/claude-api preserved-thinking-migration` workflow, sets `prefix_mismatch_behavior` on every request under the `thinking-binding-controls-2026-08-01` beta header. The Claude API never returns a `thinking_mismatch_allowed` entry in `input_transformations` to a request that sets that field; the entry means that a `thinking` block failed the prefix check and was let through. When one shows up anyway, the probe concludes that the field was stripped en route, counts the turn as not evaluated and calls the run inconclusive, which is what exit code 1 signals. The engineer should find what removes the field, then rerun.